**Q: Got my `BatchCreateRequestParams` built. Is that what goes into `batches.create`, or is there another layer? (Rust, Claude Message Batches.)**

There is one more layer. In the Anthropic Rust SDK, each request in a Message Batch is wrapped in a `BatchCreateRequest`, whose builder takes two things: `.custom_id(id)` for an identifier that you choose, and `.params(params)` for the `BatchCreateRequestParams` value that holds the model, messages and token limit.

```rust
let entry = BatchCreateRequest::builder()
    .custom_id("request-2")
    .params(params)
    .build();
```

Build one such wrapper per prompt and pass them together to `client.messages().batches().create(requests).await?`. The identifier returns as `line.custom_id` on the matching result line, which you need because results arrive in any order.